**One map of the activity data an organization can pull**

A data engineer named Rosa has been asked to load her organization's activity figures into the company warehouse. She needs to know what kinds of data exist and whether each requires its own style of integration.

The Anthropic TypeScript SDK groups this data under `client.organization.analytics`, which has seven sub-resources: `summaries`, `users`, `apps.chat.projects`, `connectors`, `plugins`, `skills` and `artifacts`. They all share one shape. Each has a single method, `list({ ...params })`, which sends a GET request to a path under /v1/organizations/analytics/ and returns a page cursor type, meaning a page of results. None has create, update, retrieve or delete methods, so Rosa can build her loader entirely from `list` calls.

```ts
// client is the Anthropic SDK client; each params object holds request parameters
const analytics = client.organization.analytics;
const summaries = await analytics.summaries.list({ ...summaryParams });
const skills = await analytics.skills.list({ ...skillParams });
```